**`disableNonessentialServices`**

`disableNonessentialServices` is the managed-configuration key in Claude Desktop on third-party (3P) that governs connector and site icons, artifact previews, and MCP App widgets. Setting it to `true` turns off the icon fetches and the sandboxed iframe pages that render previews and widgets. Anthropic is not the destination for every one of these requests: some go to third-party hosts, such as the icon fetches to `www.google.com` and `*.gstatic.com`.